Field names like `Text1` or `Field_7` say nothing about what belongs in them, since the real label may appear only on the printed page. To cope, Claude is instructed to screenshot the pages with `get_screenshot` and line up each bounding box from the `formFields` that `display_pdf` returned with the label a person sees. Values are requested using those visible labels, or inferred from context, entered with `fill_form` and shown in another screenshot for the user to confirm or edit. This is the visual form-filling workflow of the view-pdf skill in the pdf-viewer plugin.